**Creating a Claude Managed Agent with custom tools in Python: is the metadata line required?**

*I copied the agent setup from the MongoDB Atlas fraud-review cookbook. There's an `anthropic_cookbook` tag in it. Will things break if I delete that?*

You can delete it. The argument `metadata={"anthropic_cookbook": "claude-cookbooks/cma-with-mongodb-atlas"}` only tells Anthropic which cookbook the agent came from, and it is safe to remove. Without it, the Python SDK call for Claude Managed Agents, found under the `client.beta` namespace, is:

```python
agent = client.beta.agents.create(
    name="MongoDB Atlas fraud reviewer",
    model=MODEL,
    system=SYSTEM,
    tools=TOOLS,
)
```

Here `MODEL` names the model, `SYSTEM` is the system prompt string, and `TOOLS` is the list of tool definitions. In the fraud-review example, each definition has `"type": "custom"`, a `name`, a `description` and an `input_schema`. The returned `agent` carries the `id` and `version` that a session uses to reference it.